An editor who spends her days assembling and curating reference material wants to know whether a large professional information company sees AI helping with that work. At the time of Anthropic's case study, Thomson Reuters was exploring computer vision capabilities to help its editorial teams curate content more efficiently, as it continued expanding its use of Claude. It was also exploring agent frameworks for complex tax workflows.

CTO Joel Hron explained the interest: "Our editorial workforce spends significant time building and curating content—we see tremendous potential to accelerate these processes with Anthropic’s computer vision and tool use capabilities." He also said Thomson Reuters has been vocal about its AI investment as a strategic part of its products going forward. Both efforts were described as exploration, so the editor should not treat them as finished features.